To tighten its network, a warehouse-robotics company pointed the hostname of its alert receiver at an internal address. Alerts from Anthropic stopped, and they stayed stopped after the DNS change was undone.

This is automatic disabling in organization webhooks, which are in beta on the Claude API and deliver events about your organization to a URL you register. Anthropic disables an endpoint in three cases:

- Its URL resolves to a non-public IP address, as happened here.
- It answers with a redirect (`3xx`).
- Its deliveries keep failing.

Events that occur while the endpoint is disabled are skipped and never sent later, and no notice goes out. Get the endpoint through the Admin API and read `disabled_reason`. Fix the cause, send `"state": "enabled"` in an update request, and then check your keys and buckets for anything missed.